`use_cache` controls whether the Claude API's web fetch tool, which retrieves page content server-side, goes around its fetch cache. Setting `use_cache: false` bypasses the cache. Support starts at `web_fetch_20260309` and continues in later versions such as `web_fetch_20260318`. The setting is meant for two situations only: the user has asked for fresh content, or the page being fetched changes quickly. Outside those cases, leave it unset.